A nightly Python job at a marketing agency exports the full upload history of a campaign-brief plugin to a spreadsheet. The developer expects to write a loop that requests one page after another. With the Anthropic Python SDK and the Claude Enterprise Plugins API, that loop is already handled.

```python
client = anthropic.Anthropic()

versions = client.organization.plugins.versions.list(
    "plugin_01Hq3vX8kZcN2mB7pR4tY9wL", limit=50
)

for version in versions:
    print(f"{version.id}: {version.manifest_version}")
```

The first argument is the plugin ID. Each item is a plugin version, the immutable snapshot of files from one upload. Iterating with `for version in versions:` automatically fetches more pages as needed, so a plugin with more than 50 versions is still exported in full. Items arrive ordered by `created_at` descending. The job needs an Enterprise Admin API key with the `read:plugins` scope.